**Some of our local Claude Code sessions never show up in the Compliance API, and a friend at another company says theirs vanish after a month. What could explain that?**

Data handling arrangements could explain both. Local sessions are the ones that run on users' machines, and Anthropic's Compliance API skips any local session for which zero data retention (ZDR) is in effect. If ZDR applies to your missing sessions, no transcript was captured.

Your friend's experience matches an organization with HIPAA readiness enabled. In that case the Compliance API captures local sessions from Cowork and Claude Code only, and it stores those transcripts for 30 days rather than the usual 6-year default.